An engineer wiring up OpenTelemetry for a Claude Console organization through the Admin API might add a destination, attach a workspace and test it:

```
POST /v1/organizations/telemetry_destinations
POST /v1/organizations/telemetry_destinations/{destination_id}/workspaces/{workspace_id}
POST /v1/organizations/telemetry_destinations/{destination_id}/test
```

Each step requires an `org:admin` access token by default, as do changing or deleting a destination and removing a workspace from it. A Console Admin API key can never do the first two steps. Replacing the IP allowlist (`POST /v1/organizations/ip_allowlist`) and toggling the Compliance API (`POST /v1/organizations/compliance_settings`) complete this group, the security and monitoring sensitive actions.